`hostPattern` treats unusual `git` addresses differently in Claude Code's two managed marketplace lists. If a `git` source has no scheme and isn't in git's `user@host:path` SSH form, it has no host for the `strictKnownMarketplaces` allowlist, so no `hostPattern` entry there matches it. In the `blockedMarketplaces` blocklist, Claude Code takes a host from a wider set of forms, so an entry can still match that address. Before v2.1.234, the allowlist's `hostPattern` also matched some forms that git doesn't treat as SSH addresses.